Before letting Claude Code run build scripts from an unfamiliar open-source repository, Ingrid copies the project to a spare machine. She doesn't want those shell commands roaming her files or her network.

Claude Code's Bash sandbox addresses that worry directly. The `sandbox` settings isolate Bash commands from the filesystem and the network, and the key `sandbox.enabled` turns Bash sandboxing on. The supported platforms are macOS, Linux and WSL2.

Both `sandbox` and `sandbox.enabled` can go in any settings file. The choices are `~/.claude/settings.json` for user settings, `.claude/settings.json` for project settings, `.claude/settings.local.json` for local settings, and the managed settings that an organization deploys. Ingrid works on a Mac, so she sets `sandbox.enabled` in her user file.